# Which API should manage MCP tunnel certificates: `/v1/tunnels` or the Admin API?

Anthropic trusts a set of certificates for each MCP (Model Context Protocol) tunnel, and archiving a certificate removes it from that set. The Claude Admin API has a beta endpoint for this, Archive Tunnel Certificate, at `POST /v1/organizations/tunnels/{tunnel_id}/certificates/{certificate_id}/archive`. That endpoint is deprecated in favor of `/v1/tunnels` on the Claude API, so the right choice depends on whether the integration already exists.

**If the integration is new,** build it on `/v1/tunnels`. Requests should carry the `anthropic-beta: mcp-tunnels-2026-06-22` header and a WIF token that has the `workspace:manage_tunnels` scope.

**If the integration already calls the Admin API endpoint,** it keeps working for now with the `anthropic-beta: mcp-tunnels-2026-05-19` header and the `org:manage_tunnels` scope. That holds only during the migration window.

| | Admin API archive endpoint | Claude API |
|---|---|---|
| Path prefix | `/v1/organizations/tunnels` | `/v1/tunnels` |
| Status | Deprecated, to be removed | Supersedes the Admin API endpoint |
| `anthropic-beta` value | `mcp-tunnels-2026-05-19` | `mcp-tunnels-2026-06-22` |
| Scope | `org:manage_tunnels` | `workspace:manage_tunnels`, on a WIF token |
| Intended for | Existing integrations, during the migration window | New integrations |

**Can an existing integration stay where it is indefinitely?** It cannot. The Admin API archive endpoint will be removed after the migration window, so a team that relies on it has to plan a move. Three things differ on the other side: the path becomes `/v1/tunnels`, the beta header value becomes `mcp-tunnels-2026-06-22`, and the credential becomes a WIF token scoped to `workspace:manage_tunnels` in place of `org:manage_tunnels`.